Your payment handler should confirm for itself that the approval has passed before it moves any money, and a deploy handler should do the same with its check. The reason is that a model such as `claude-opus-5-6` can request the risky step while the approval call is still open, and how it interprets a tool result is no safeguard. This ordering arises with async tools on the Claude Messages API (Claude Opus 4.8 and newer), where a `tool_result` with `status: "running"` leaves a call unfinished and Claude goes on calling your other tools.